# Decision Guide: Output and Verification in k12-check-for-understanding

The k12-check-for-understanding skill from Anthropic's k12-teacher-skills repository has Claude deliver a short formative math check and a teacher guide. These questions decide what Claude does once the items are designed.

**Which output path applies?** Step 5 takes place in the turn that completes the build (Step 4) and begins with a full read of `references/output.md`. Claude then checks whether its artifact tool can create an artifact from a published type, and takes the first row that fits.

| Situation | Action |
|---|---|
| Slides is in the type list | Read `rendering/claude-artifact.md` and make the check that way |
| Slides is absent, or no such tool exists | Write both files to `$OUTPUT_DIR` |

**Does an item have a figure?** If so, the skill's checklist requires `<title>` and `<desc>` together with `role="img"` and `aria-labelledby`, in both files. Item text and choice order must be identical across the two.

**Can `references/verification.md` be opened yet?** Only when both files exist. It is off limits in Steps 4 and 5, since it gates the written artifact and is not build guidance. The skill's reasoning is that an early read turns it into a checklist ticked against what Claude meant to write.

**Is the check ready to deliver?** Not until Step 6 is done. Claude reads `references/verification.md` in full, reads both files back from `$OUTPUT_DIR` (the deck and the guide on the slides path), and puts every item through two gates. One asks whether more than one choice can be defended. The other asks whether a real student's reasoning reaches each distractor, meaning each wrong choice. Claude fixes what turns up and rewrites the files. The skill calls delivering a check that has not been through both gates a critical failure.